A team lead preparing a budget review has been copying daily token counts into a spreadsheet to guess at spending. She wants to see money rather than tokens over time.

Claude Desktop v1.40609.0 (2026-08-27) added an estimated-cost view to the Usage page chart for third-party (3P) deployments. It depends on the organization having turned on cost estimates; with that in place, the chart can switch between tokens and estimated cost. Cost is plotted per day, or per week when the chart covers 90 days. One detail matters when she reads it: a day containing turns that have no estimate appears as a gap rather than as $0, so a gap should not be recorded as a day without spending.